# Worked Example: A Desk Phone in the Zoom Phone API

This example follows one device through the Zoom Phone API, using operations inventoried by the Zoom plugin in Anthropic's knowledge-work-plugins repository. Paths are relative to `https://api.zoom.us/v2`, and names in braces are placeholders for IDs.

**Choose a provision template.** Provision templates are a resource with their own path. List them with `GET /phone/provision_templates` (`listAccountProvisionTemplate`), or add one with POST on that path (`addProvisionTemplate`). At `/phone/provision_templates/{templateId}`, GET reads a template (`GetProvisionTemplate`), PATCH changes it (`updateProvisionTemplate`) and DELETE removes it (`deleteProvisionTemplate`).

**Add the device.** `POST /phone/devices` adds it (`addPhoneDevice`). Afterwards, `GET /phone/devices` lists devices (`listPhoneDevices`) and `GET /phone/devices/{deviceId}` shows this one's details (`getADevice`).

**Update its template and assign an entity.** Both calls use paths nested beneath the device:

```
PUT  /phone/devices/{deviceId}/provision_templates
POST /phone/devices/{deviceId}/extensions
```

The first call, `updateProvisionTemplateToDevice`, updates the device's provision template. The second, `addExtensionsToADevice`, assigns an entity to the device.

**Edit the device later.** The device itself is updated with `PATCH /phone/devices/{deviceId}` (`updateADevice`). The methods differ here: the template update is a PUT on a nested path, and the device update is a PATCH on the device path.

**Take things apart.** Two DELETE operations have different targets:

```
DELETE /phone/devices/{deviceId}/extensions/{extensionId}
DELETE /phone/devices/{deviceId}
```

The longer path is `deleteExtensionFromADevice`, which unassigns an entity from the device. The shorter one is `deleteADevice`, which deletes the device.